**Q: A colleague says that if I ask "is this play worth it", Claude won't give me a straight yes or no with the Common Room plugin. Is she right?**

She is. The roi-attribution skill in the partner-built Common Room plugin tells Claude to avoid a yes/no verdict on a play, which in Common Room is a segment. The reason is that the analysis has no control group.

Claude is instead told to say whether the evidence is thin or strong and to name what would firm it up. The skill gives three examples: contact-level matches (a contact the rep acted on appears on the opportunity), a second month of data, or a comparable play.